**Q: I wrote a long persona for my Claude Managed Agents agent and pasted it into `description`, since it describes how the agent should act. A colleague says that's the wrong field. Who's right?**

Your colleague is right. The system prompt goes in `system`, an optional top-level string on the agent object. `description` is a separate optional string that describes the agent.

```json
{
  "name": "Code reviewer",
  "model": "claude-opus-5-6",
  "system": "You review pull requests and explain each issue briefly.",
  "description": "Reviews pull requests for the web team"
}
```

Move the persona text into `system` and keep a summary of the agent in `description`. Neither field is required, as only `name` and `model` are. Because the agent is a persistent, versioned resource, update the existing agent in place rather than creating a new one for this fix.